A backend engineer named Kwame spent an afternoon hunting for the call that would reserve a video room ahead of a customer support chat and return a number to hand to the agent. For the Zoom Video SDK there is nothing to reserve. According to the Video SDK skill in the partner-built Zoom plugin (anthropics/knowledge-work-plugins), sessions are created just-in-time instead of in advance. A session does not exist until someone joins, and the first participant's join is what creates it:

```javascript
await client.join('my-custom-session-123', signature, 'User Name');
```

The first argument is the topic, a string that identifies the session, and `signature` is the authorization JWT. Kwame will not receive a numeric meeting ID of the kind Zoom Meetings uses, because Video SDK sessions have none. His support agent and customer only need to join with the same topic.